**The Auto mode workaround that outlasts the built-in safety check**

To stop failed turns caused by rejected Auto mode review requests in Claude Desktop on third-party (3P) behind an LLM gateway, one workaround keeps working after the built-in safety check has ended. Its cost is that Auto mode disappears from both tabs, Code and Claude. An administrator switches off two settings, and users must afterward quit Claude Desktop and open it again. The settings are **Server-side Auto mode checks** and **Allow Auto mode**, whose key is `autoModeEnabled`.